A freelance developer wants her coding agent to rename one function and fix a typo in a settings page. She wonders whether to set up several agents and a repeating job, as she did for a large migration last month.

Delba de Oliveira and Michael Segner address this in "Loop engineering: Getting started with loops," a Claude Code article dated June 30, 2026. The Claude Code team defines loops as agents repeating cycles of work until a stop condition is met. To manage token usage, the authors advise choosing the right primitive, meaning the Claude Code feature that drives the work, and the right model for the job. Smaller tasks don't need multiple agents or loops, and some tasks can use cheaper and faster models. For her rename and typo, one ordinary prompt fits, and she can consider a cheaper, faster model for it.